**"Assignment required?" and Claude's Microsoft 365 connector**

"Assignment required?" is a property of an enterprise application in the Microsoft Entra admin center at entra.microsoft.com. Setting it to "Yes" limits which people in a tenant can authenticate to Microsoft 365 through Claude. An admin opens the M365 MCP Server for Claude application, changes the setting under Properties, and adds the permitted users or groups under Users and groups. M365 MCP Client for Claude needs identical treatment, because both components have to be restricted to the same set of authorized people.